A platform administrator at a logistics company has four requests in his queue. The payments repository needs its own Claude Code setup. One directory inside a large repository needs something different from the rest. An engineer wants personal preferences of her own. Leadership wants certain rules to hold across the whole company. He assumed he would have to pick one configuration for everybody.

Claude Code supports configuration at four levels, and each request maps to one of them. Per-codebase configuration covers the payments repository, per-subfolder configuration covers the special directory, per-user configuration covers the engineer's preferences, and enterprise-wide policies cover the company rules. For configuration that a team should share, the Claude Code team advises checking `settings.json` into git. Organization policy can also disable some capabilities, including sandboxing, remote control, scheduled cloud jobs and voice, all of which are off by default.